Having no parent organization limits what a Claude Console organization can reach in the Compliance API. The chain runs like this: chats, files, and other content are read with a scope such as `read:compliance_user_data`, only a Compliance Access Key can hold that scope, and an organization without a parent can't create one. Organizations in this position are called standalone Claude Console organizations, and the content endpoints aren't available to them.